**Braille displays, slow connections and transcripts in Claude Code**

A person reading on a braille display, working over a slow connection, or keeping a transcript of a session may want plain output from the Claude Code CLI. All three cases are served by the same feature, even when no screen reader is involved. That feature is screen reader mode, available from Claude Code 2.1.181 onward, which was developed with and for people who use screen readers.